Anthropic Interviewer, Anthropic's research survey tool on Claude Free, Pro and Max, is used for multiple studies, and one person may take part in more than one. Under the terms for sessions completed on or after March 23, 2026, Anthropic may analyze such a participant's responses from the different studies together. The goal of that combined analysis is to understand how perspectives change over time.